A somewhat small dataset, an absent human baseline or one or two saturated items make an eval noisier or less general, yet leave its conclusions standing. Other faults are likely to make its numbers actively misleading. Examples are retries counted in latency, a judge that is non-deterministic, ground truth within the agent's reach, infrastructure errors marked as model failures, and "no answer" treated as "negative answer." Claude is told to report the misleading kind first and keep the two separate, under "Distinguish severity" in the `audit.md` file of Anthropic's eval-audit-and-sweep skill.